**`data` and `next_page`: the response of List Spend Limit Increase Requests**

`data` and `next_page` are the two top-level fields in the response of `GET /v1/organizations/spend_limit_increase_requests`, a beta organization endpoint of the Claude API. `data` is an array of `BetaSpendLimitIncreaseRequest` objects, each one a spend limit increase request. `next_page` is a string or null and carries the pagination cursor. The outline below trims the request object to three of its fields.

```json
{
  "data": [
    {
      "id": "id",
      "status": "approved",
      "type": "spend_limit_increase_request"
    }
  ],
  "next_page": "next_page"
}
```